**The `/risk-score` command**

`/risk-score` is the command provided by PagerDuty's Pre-Commit Risk Score plugin. It does four things: it maps the repository to a PagerDuty service, checks whether that service has active incidents, analyzes 90 days of incident history, and identifies correlations between the areas a developer is changing and the areas that have caused incidents in the past.

```
/risk-score
```